**Pairing Anthropic's models with proprietary data**

Combining a partner's "leading assistants and models with Travelers' proprietary data and expertise" is how Travelers works with Anthropic, with the stated aim "to help drive our agenda across the enterprise." The partnership was also called "important to how we execute on AI at scale." These words come from Travelers' Chief AI Officer, Matt Gorman, as quoted in Anthropic's customer case study.